**Q: Someone handed me `(N + 1) × R × $X` as the spend for tuning our Claude app against its eval. What do the letters stand for?**

A: N is the number of planned improvement rounds, and the extra 1 is the baseline run. R is the number of reps, and $X is the cost of one pass over the cases at one rep. As an illustration, 4 rounds at 2 reps with a $15 pass gives (4 + 1) × 2 × $15 = $150.

The figure is also a commitment. The N, R and case count behind the approved amount must be what actually gets run. If a later decision about reps or the data split pushes the total above the approved ceiling, flag it before proceeding.